**Q: We already export raw API bodies from Claude Code. I figure those are a superset of everything, so the tool logging flags can't send our backend anything new. True?**

Not in Code Mode. `OTEL_LOG_RAW_API_BODIES` emits the Anthropic Messages API request and response JSON as `api_request_body` and `api_response_body` log events. In Code Mode, your telemetry backend can receive output through `OTEL_LOG_TOOL_DETAILS` and `OTEL_LOG_TOOL_CONTENT` that those bodies lack.

The first of those variables logs tool parameters in tool events and span attributes. The second logs tool content in the `tool.output` span event and requires tracing. Treat each one as a separate decision for Code Mode sessions, since the raw bodies may not show everything they send.